A craft brewery's Ruby app lets Claude log brewing batches through a tool whose schema marks `batch_name` as required. One morning a batch appears in the list with long tasting notes and no name at all.

The tool is a `BaseTool` subclass with `eager_input_streaming` enabled. That option stops the Claude API from buffering and validating the input on streamed requests, and the SDK helper does not fill the gap. In the Claude SDKs' Tool Runner (beta), Ruby's `BaseTool`, Java's annotated classes and Go's struct tags generate the schema but let input with a missing required field through.

The brewery has two fixes. It can validate inside `run`, confirming that `batch_name` and every other required field are present before writing the record. Or it can leave `eager_input_streaming` off for this tool, which restores the buffered, validated default. Tools written in Java or Go face the same choice.